**Add to Slack** should be clicked during Claude Tag setup even when the Claude app is already in the Slack workspace. In that case it reinstalls over the existing app with its current permissions and keeps the workspace's settings. Claude Tag, offered on Team and Enterprise plans, is Claude working in a team's Slack channels, and a team that used the earlier Claude in Slack follows the same setup steps while its existing app stays.